**Q: I'm a shift supervisor, not a systems person. Who is the Claude for Manufacturing setup interview meant for, and what if I don't know an answer?**

It is meant for people in roles like yours. The plugin's onboarding skill assumes that the person answering is a quality manager, a supervisor, an estimator or a plant manager, and not an IT admin. It therefore tells Claude to ask in that person's language and to put one question at a time. For maintenance, for example, the question is "What do you use for maintenance, if anything?" When you don't know something, you can say so: the skill has Claude treat "I'd have to ask" as a complete answer.